A parser that expects XML from the first character has no use for a greeting placed before the document. On Claude models that allow it, the developer removes that friendly preamble by writing the start of the desired format into the `Assistant` turn, which also enforces the structure of what follows. This is prefilling. Claude Mythos Preview, Claude 4.6 and later models do not support it; structured outputs (on models that support it) or system prompt instructions take its place.